The `read:analytics` scope is what makes an Enterprise Admin API key, created in claude.ai, an Analytics API key. A key with this scope works with two APIs: the Claude Enterprise Analytics API and the Usage and Cost Analytics API. The scope does not extend to Admin API endpoints such as those for members and invites; calling them requires other scopes on the Enterprise Admin API key.